`multiagent_20261001` is the `type` value of the optional `multiagent` object on a Claude Managed Agents agent. Within the object, `subagents` holds `predefined_agents`, the roster of agents this agent may delegate to. `workflows` controls dynamic workflows, which are on unless disabled, and the system prompt should get a line for workflow runs. The shape passed to `agents.create()` is:

```
{type: "multiagent_20261001", subagents: {type: "enabled", predefined_agents: [...]}, workflows: {type: "enabled"}}
```